Maintainers of an open-source mapping library want their triage agent to check whether a contribution's build is green before commenting. They would like that tool's definition in a small file of its own, reviewable apart from the prompt.

`ant apply`, the `ant` CLI command (version 1.30.0 or later) for managing Claude API resources as files, accepts a custom tool as JSON. This is `agents/tools/get_ci_status.json`:

```json
{
  "type": "custom",
  "name": "get_ci_status",
  "description": "Get the CI status of a pull request",
  "input_schema": {
    "type": "object",
    "properties": {
      "pull_request": {"type": "integer"}
    },
    "required": ["pull_request"]
  }
}
```

The `input_schema` declares one required integer, `pull_request`. The agent file in `agents/` pulls the tool in through its frontmatter:

```yaml
tools:
  - ./tools/*.json
```

`ant apply` inserts the file's contents at that spot in the list. The file stays in the subdirectory because the command refuses to insert a file it would also read as an agent.